**Which ID to pass when working with one tunnel certificate in Go**

When fetching or archiving a single tunnel certificate with anthropic-sdk-go, the string after the context must be the certificate ID. Creating and listing certificates take the tunnel ID there instead, and both IDs are typed `string`. The fetch is GET /v1/tunnels/{tunnel_id}/certificates/{certificate_id}, and the archive is a POST to that path with /archive appended. Each yields `*anthropic.BetaTunnelCertificate`. The beta methods are `Get` and `Archive` on `client.Beta.Tunnels.Certificates`.

```go
client.Beta.Tunnels.Certificates.Get(ctx context.Context, certificateID string, params anthropic.BetaTunnelCertificateGetParams) (*anthropic.BetaTunnelCertificate, error)
client.Beta.Tunnels.Certificates.Archive(ctx context.Context, certificateID string, params anthropic.BetaTunnelCertificateArchiveParams) (*anthropic.BetaTunnelCertificate, error)
```